**Q: What file types can show up when the Compliance API logs an artifact export? I got "unspecified" on one and wondered if that's an error.**

It's a normal value. On the `claude_artifact_exported` activity from `GET /v1/compliance/activities`, the `export_format` field gives the format of the export, and `unspecified` stands for any format other than the named ones.

The named formats are `csv`, `docx`, `html`, `image`, `markdown`, `pdf`, `pptx`, `text`, `video`, `xlsx` and `zip`. With `unspecified`, that makes twelve possible values today. Values may be added over time, so write your parser to accept a format string that it hasn't seen before instead of rejecting the record.